**We're three weeks from an MCP spec release and I have a small, really useful addition. Can I still squeeze it in?**

You can't, because the release is in hard freeze. Under SEP-3398, the Model Context Protocol (MCP) process proposal accepted on 2026-10-14, hard freeze begins 1 month before a specification release, and from then on every change to the frozen specification needs approval through a full Core Maintainer vote. Only changes that address critical security vulnerabilities, or release-blocking correctness or interoperability defects, are eligible for that vote. Feature additions and discretionary redesign do not qualify, and changes that miss the emergency criteria must not be submitted for a vote at all.